`tres-rollup-review`, a skill in the TRES Finance plugin for Claude Code, computes the exact sub-transaction impact of a rollup rule. It applies every filter of the rule through `subTransactionRollupRulePreview` and flags three kinds of problem: zero matches, overlap, and configuration problems. The skill runs in two ways. `tres-rollup-rules` invokes it as a quality gate before creating a rule, and it can also run standalone to review submitted or existing PENDING rollup rules.